`CLAUDE_CODE_ENABLE_FEEDBACK_SURVEY_FOR_OTEL` is an environment variable for Claude Code, the agentic coding tool from Anthropic, and it was added in version 2.1.136. Its job is to re-enable the session quality survey. It is meant for enterprises that capture the responses through OpenTelemetry, which is what the `OTEL` at the end of the name refers to.

```
CLAUDE_CODE_ENABLE_FEEDBACK_SURVEY_FOR_OTEL
```